Turning repeatable questions and answers from past interactions into entries in a knowledge base was the purpose of self-learning loops, a Claude-based mechanism still in development when Anthropic published its customer story. Two goals accompanied that work: reaching 80% automation rates and growing into a multi-channel help desk. The company pursuing these plans was Tidio, the e-commerce customer service platform behind the Lyro AI agent.